A real-estate listing assistant is moving to Claude Fable 5.1. To save effort, the team tests with conversations recorded on their previous model. The replay shows no lost reasoning, even though they know the app rewrites its system prompt between turns.

Claude Fable 5.1 has preserved thinking: each `thinking` block's `signature` records the conversation that produced it, and the Claude API requires a match on replay. A block minted by a model without preserved thinking carries no such record. If the old model lacked the feature, replaying its capture can never show a prefix break, meaning a mismatch in the content before the block.

The team needs conversations captured on the target model. The replay script `drop_block_probe.py` prints the capture's model ids, which they should check.